# Questions and answers: Anthropic SDK packages across languages

These answers are for teams adding Claude Managed Agents, a beta feature of Claude Platform, to services written in different languages.

**Which languages install with one command and one package?**
Python uses `pip install anthropic`, and Ruby uses `bundle add anthropic`. For TypeScript the package is scoped: `npm install @anthropic-ai/sdk`. A C# project runs `dotnet add package Anthropic`, with a capital A. Go fetches a module path ending in `/v2`: `go get github.com/anthropics/anthropic-sdk-go/v2`.

**What goes in a Java build file?**
The coordinates are group `com.anthropic`, artifact `anthropic-java` and version 3.27.0. Gradle writes them as `implementation("com.anthropic:anthropic-java:3.27.0")`. Maven spells them out:

```xml
<dependency>
    <groupId>com.anthropic</groupId>
    <artifactId>anthropic-java</artifactId>
    <version>3.27.0</version>
</dependency>
```

**What is installed next to the PHP SDK?**
Guzzle comes in through the same Composer command as the SDK, whose package name is `anthropic-ai/sdk`:

```bash
composer require "anthropic-ai/sdk" "guzzlehttp/guzzle:^7"
```

**How is a Rust project set up?**
Cargo adds the `anthropic` crate first and Tokio second, with two Tokio features switched on:

```bash
cargo add anthropic
cargo add tokio --features macros,rt-multi-thread
```

**Do field names change when code is ported between SDKs?**
The host list of an environment shows that they can. An environment defines the sandbox where an agent runs, and one with `limited` networking has a list called `allowed_hosts`. The Java and PHP SDKs name it `allowedHosts`, whereas the C# and Go SDKs name it `AllowedHosts`. Under any spelling, the list extends to web search and web fetch, two tools that run outside the sandbox. They produce no search results or pages while no hosts are listed, so the hosts that an agent relies on have to be added.